**Common misconception: "Something else sends my requests, so the prefix check isn't my problem"**

On Claude Platform, a request that returns thinking blocks to a model with preserved thinking, for example Claude Opus 5.6, undergoes a prefix check. The request fails that check if `system`, `tools` or an earlier message was altered after a block was written, or if a thinking block between others went missing or changed position. Handing work to other software removes this concern in some setups and not in others.

**The Claude Agent SDK is a conditional exemption.** When the SDK manages the history, you have nothing to change as long as the system prompt you give it stays the same. Consider a support bot that passes the SDK a system prompt containing today's date. The SDK holds the history, yet the condition breaks at midnight: the prompt changes, the thinking already in the conversation becomes invalid, and the next request can fail. The append-only remedy is to leave the system prompt untouched and mention the new date in a message at the end.

**A library, proxy or gateway is no exemption.** Append-only code returns assistant turns exactly as received, sends one fixed copy of `system` and `tools` per conversation, and puts updates in new messages at the end. Those habits are enough only when nothing rewrites requests in transit. If such a layer sits between your code and the model, capture what it sends and set that beside what you sent. A difference in `system`, `tools`, earlier messages, or the presence and order of thinking blocks is the kind of change that fails the check.